**Two ways to reach Claude through Google Cloud**

Claude is available on Google Cloud in two separate offerings, and they are run by different companies. Claude Models on Google Cloud (Anthropic managed) is the Claude API as Anthropic operates it, entered through a Google Cloud project. The Google side supplies three things: the credentials a caller signs in with, access control through Google Cloud IAM (Identity and Access Management), and billing through Google Cloud Marketplace.

The second offering is Google Vertex AI, which Google operates. Claude on Vertex AI now goes by the name "Claude Models on Google Cloud (Google managed)" and belongs to Google Cloud's Agent Platform. It is a distinct product with endpoints, a request format and a feature set of its own, and its SDK client is `AnthropicVertex`.

The two names differ only in the parenthetical. Dropping it leaves "Claude Models on Google Cloud", a phrase that covers both offerings and therefore identifies neither. The same holds for a bare "Google Cloud".

Because Anthropic runs the first offering, most of what a developer knows about the Claude API carries over. Request bodies have the same shape, streaming works the same way, responses look the same, and the `anthropic-version` and `anthropic-beta` headers are unchanged. The URL is the exception: requests go to the host `claude.googleapis.com`.

Model IDs carry over as well. A request names `claude-opus-5-6` or `claude-sonnet-5-6` exactly as it would on the Claude API, without adding a prefix and without an `@` date separator. Which features are available is determined per feature for this platform, so matching request shapes do not guarantee that every Claude API feature is offered.